On the debit side of a standard payroll journal entry, two accounts carry the cost of a payroll run. Gross wages by person, allocated, are debited to wages expense (or to job cost). The employer's share of payroll tax, and only that share, is debited to employer payroll tax expense. This layout is the one described in Books Sync, the ledger-posting reference of the payroll-prep skill in Anthropic's small-business plugin.